"Sign-in scopes, tokens, and claims" is the dedicated reference for sign-in requests in Claude Platform OAuth (beta). It supplements the general OAuth endpoints and parameters, so a developer building sign-in uses both. Where the sign-in rules say one thing and the general rules say another, the sign-in rules are the ones to follow for a sign-in request.